**Comparing the two endpoints of the Agent Battle bot**

In Agent Battle, the "Claude Plays Minecraft" workshop in Anthropic's `anthropics/cwc-workshops` repository, the Minecraft bot is controlled through two HTTP endpoints on port 8088. One observes and the other acts.

| | `GET /state` | `POST /action` |
|---|---|---|
| Purpose | Reads a snapshot | Runs an action |
| Body | None shown | `{"name": "...", "args": {...}}` |
| Reply | JSON snapshot | `{"ok":true,...}` or `{"ok":false,"error":"reason"}` |

```bash
curl -s localhost:8088/state | jq .

curl -s -XPOST localhost:8088/action \
  -H 'content-type: application/json' \
  -d '{"name":"chat","args":{"text":"hello world"}}'
```

The first command prints the snapshot, and the second sends a `chat` action with the text "hello world".

On the reading side, the snapshot's top-level fields are `connected`, `position`, `health`, `food`, `time_of_day`, `dimension`, `inventory`, `equipped` (the hand plus armor for head, torso, legs and feet), `nearby_blocks`, `nearby_entities`, `busy` and `last_error`.

On the acting side, eight names are accepted. A `?` marks an optional argument.

| Action | Args |
|---|---|
| `mine_block` | `{name, max?}` |
| `craft_item` | `{name, count?}` |
| `smelt` | `{input, fuel, count?}` |
| `go_near` | `{block_name?, entity_name?, pos?}` |
| `place_block` | `{name, against?}` |
| `equip` | `{name, destination?}` |
| `drop` | `{name, count?}` |
| `chat` | `{text}` |

Actions run strictly one at a time. A call that arrives while another action is in progress is answered with HTTP 409 and `{ok:false,error:"busy"}`.